**Q: My Claude Code hook swaps secrets out of Bash commands, which is great, but I get asked to confirm every time it does. Can't I just have it go through quietly?**

You can, but consider what you give up. The prompt appears because your PreToolUse hook returns `permissionDecision: "ask"` together with `updatedInput`, the field that carries the rewritten call. With `ask`, Claude Code shows you the rewritten command, you approve it, and it then runs without the secret.

Changing the value to `"allow"` makes the rewritten call run with no prompt. The catch is scope: it skips approval for every command that the pattern matches. If your pattern is `sk_live_\w+`, any Bash command containing such a key gets redacted and executed without your review. Keep `ask` if you want to see those commands first.